On an outpatient claim, the reason for the visit comes first as the first-listed diagnosis. Next come the conditions that were evaluated, managed or treated that day, and managing includes refilling a medication or noting "stable, continue current plan". Chronic comorbidities come last, and they appear only when the visit addressed them or they changed medical decision-making. This ordering, attributed to the ICD-10-CM Official Guidelines for outpatient coding, is set out in the icd10-cm-skill of Anthropic's Claude for Healthcare plugin, which treats the claim as a record of the encounter rather than of the whole chart.